**We're on Claude Enterprise. Do I have to go through device management every time I want to change a Claude Desktop setting for the organization?**

Not for the most-used settings. Anthropic announced in the claude.com changelog that an organization's Owners can now set the most-used Claude Desktop settings from Organization settings, and the change needs no device management push. Two conditions apply. Managing Desktop settings this way is in beta, and that beta is on Claude Enterprise. The announcement also covers the most-used settings specifically, so it should not be read as a claim about every Claude Desktop setting.